A manufacturer's maintenance-tracking application is a .NET project, and the team wants Claude to turn technicians' shorthand into readable repair notes. They would like to stay in C# and avoid assembling HTTP requests by hand.

The Anthropic C# SDK gives them Claude Platform access as a NuGet package named `Anthropic`:

```bash
dotnet add package Anthropic
```

Two namespaces are needed, `Anthropic` and `Anthropic.Models.Messages`. The client class is `AnthropicClient`, and the Messages API call is `client.Messages.Create`, which is awaited. Claude Opus 5.6 is selected with `Model.ClaudeOpus5_6`, and a user turn is a `UserMessageParam` with a `Content` property.

```csharp
using Anthropic;
using Anthropic.Models.Messages;

var client = new AnthropicClient();
var message = await client.Messages.Create(new()
{
    Model = Model.ClaudeOpus5_6,
    MaxTokens = 1024,
    Messages = [new UserMessageParam { Content = "Hello, Claude" }]
});
Console.WriteLine(message);
```

After this test runs, a technician's note goes into `Content`.